`/debug [description]` is a Claude Code skill that turns on debug logging for the current session and troubleshoots problems by reading the session debug log. The optional description tells Claude what issue to focus the analysis on. Debug logging is off by default unless the session was started with `claude --debug`. Running `/debug` partway through a session therefore captures logs only from that moment forward.

```
/debug an MCP server keeps disconnecting
```